Custom output styles can't be picked from a phone or browser connected to Claude Code through Remote Control; you choose those in the session on your machine. Built-in styles are available remotely, starting with Claude Code v2.1.269. Send `/output-style` alone to see the built-in list, or add a name, for example `/output-style concise`, to switch to one.